**Q: So one of my tasks failed and I'd love to know why. Does the report from the cookbook's tool evaluation notebook only give pass or fail, or is there more detail per task?**

There is plenty of detail. In the Claude Cookbook "Tool evaluation" notebook (Python, September 10, 2025), a template called `TASK_TEMPLATE` is filled in once per task. It shows the prompt, the ground truth response (the expected answer from the evaluation file), the agent's actual response, a ✅ or ❌ for correctness, the duration in seconds, and the tool call metrics dumped as JSON. Below those come the agent's own summary of its steps and its feedback on the tools.

```python
correct_indicator="✅" if result["score"] else "❌",
tool_calls=json.dumps(result["tool_calls"], indent=2),
summary=result["summary"] or "N/A",
feedback=result["feedback"] or "N/A",
```

When the summary or the feedback is missing, that part of the report reads "N/A". Comparing the ground truth with the actual response is a good first step for a failure.